**Retiring hand-written timers around Claude calls**

For months, a fitness-coaching backend has wrapped each call to Claude in a helper that notes the start and end time and ships the numbers to a dashboard. Each new call site needs the wrapper, and developers sometimes forget it.

The Anthropic TypeScript SDK (`@anthropic-ai/sdk`) supports OpenTelemetry tracing, which covers this need. The condition is that the application registers an OpenTelemetry tracer provider, the component that collects tracing data. Once it does, the SDK emits a span, a trace record of one operation, for each request that it sends. Because the SDK creates the spans, call sites such as `client.messages.create()` need no wrapper of their own.

The spans can then be sent to the team's observability platform. Anthropic's guide "Set up OpenTelemetry with the Anthropic SDK" explains that step.